**`spendLimits.set` (Anthropic TypeScript SDK, beta)**

`client.beta.organization.spendLimits.set({ ...params })` writes an organization spend limit. This beta method of the Anthropic TypeScript SDK sends POST /v1/organizations/spend_limits and returns a `BetaSpendLimit`. It takes only an object of request parameters, with no spend limit ID as a separate argument. The `spendLimits` resource defines no `create` method and no `update` method; `set` is what it offers in their place.

```ts
client.beta.organization.spendLimits.set({ ...params })
// POST /v1/organizations/spend_limits -> BetaSpendLimit
```